`useSession` is the hook in `@zoom/videosdk-react`, the React SDK for the Zoom Video SDK, that manages the complete lifecycle of a Zoom video session. It takes positional arguments: `topic` is the session topic or ID, `token` is a JWT authentication token and `userName` is the display name. An optional `sessionPassword`, an optional `sessionIdleTimeoutMins` and an options object follow.

```tsx
const { isInSession, isLoading, isError, error } = useSession(
  topic,
  token,
  userName,
  sessionPassword,
  sessionIdleTimeoutMins,
  { disableVideo: false, disableAudio: false }
);
```